Separate refusal counts are a recommended monitoring practice for Claude API applications. A refusal is a response that a safety classifier ended, marked by `stop_reason` set to `refusal`, and error rates don't include it. The practice uses two logs: one entry for every refusal, and one for every response served by a fallback model, the second model that receives a declined request. Compare the two counts and set an alert on the gap between them.